**Two papers in my lit review reach opposite conclusions. Now what?**

Bring the conflict to Claude. When sources in a literature review disagree, Claude can analyze why they contradict each other, and it can search for further sources that might explain or resolve the discrepancy. Name both papers and the finding at issue, then request both steps in one message:

"Paper A claims [finding] while Paper B claims the opposite. Analyze why they contradict and search for other papers that might resolve or explain this contradiction."

In Claude Academy's literature review workflow, PubMed is connected, which lets Claude search beyond the papers you already have.